**Why API integrations fail after launch**

Anthropic's article "How to integrate APIs seamlessly," published October 27, 2025 under the Claude Code product label, argued that teams should move from reactive debugging to systematic integration planning. In its view, authentication, rate limits and edge cases should be handled before they break production.

Three failures open the argument. Authentication tokens expire during critical workflows and trigger 401 errors, the HTTP status for a failed authentication, which then cascade through a team's services. Rate limits, the caps a vendor places on request volume, throttle requests silently and cause timeouts downstream. Third-party vendors change their schemas, and production integrations break without warning.

The article traces these failures to the way integrations usually begin. Developers read the documentation, make optimistic assumptions, and implement authentication, successful responses and expected payloads. For a simple integration with a forgiving API, the article grants, this works. Production then exposes behavior the documentation never described: rate limits that differ from one endpoint to another, authentication headers that expire in the middle of a request, and webhook retries that arrive out of order. By the time a team finds these patterns, its users are already seeing failures.

Hand-built error handling has problems of its own. According to the article, the first retry mechanism a team writes is too aggressive and creates cascade failures. The backoff strategy, meaning the rule for how long a client waits before it tries again, then needs tuning once the team discovers that every client retries at the same moment during an outage.